**I saw `additionalMarketplaces` and `allowedMarketplaces` in a colleague's Claude Code config. Are those new settings? I manage a fleet on mixed versions, so should I switch?**

They're aliases, not new settings. On Claude Code v2.1.232 or later, `additionalMarketplaces` is another spelling of `extraKnownMarketplaces`, which registers plugin marketplaces, and `allowedMarketplaces` is another spelling of `strictKnownMarketplaces`, which governs the marketplaces users can install plugins from. In any settings file that accepts the canonical key, Claude Code reads the alias exactly as it reads that key.

For your fleet, don't switch. Versions earlier than v2.1.232 ignore the aliases, so keep the canonical spelling in any file that older versions also read, such as a managed settings file serving mixed Claude Code versions.